**Can I reuse the Claude Platform setup procedure to offer Enterprise Frontier Safeguards on Bedrock or on Google managed Claude?**

Each of those platforms has its own starting procedure. Enterprise Frontier Safeguards (EFS) for customer traffic is the beta feature that lets a company serving Claude keep eligible customers' safety data in a bucket held by the company or the customer, and its main setup steps are written for Claude Platform. For Amazon Bedrock (bedrock-runtime), begin with the setup steps for Amazon Bedrock. For Claude Models on Google Cloud (Google managed), follow the Google Cloud setup steps for platforms in place of the main ones. Both platforms support EFS on the Messages API for Claude Fable 5.2, Claude Fable 5.1 and Claude Fable 5.